**We're building both the client and the server side of MCP prompts. Beyond getting the message formats right, what is each side expected to take care of?**

The Model Context Protocol (MCP) specification version 2026-07-28 gives three implementation recommendations for prompts, each at the SHOULD level. Your server should validate prompt arguments before processing them. Your client should handle pagination for large prompt lists: a `prompts/list` response can include `nextCursor`, and the request accepts an optional `cursor` parameter. Both sides should respect capability negotiation. As part of that, a server that supports prompts must declare the `prompts` capability in its `DiscoverResult`:

```json
{
  "capabilities": {
    "prompts": {
      "listChanged": true
    }
  }
}
```